Dmitri maintains a shared settings file for a Windows team. After Git was moved to a new folder, one teammate's Claude Code quit on launch with `Claude Code was unable to find CLAUDE_CODE_GIT_BASH_PATH path`, while the others started normally with the same stale path.

A version difference explains it. Before v2.1.219, Claude Code exited at startup with that message when the path in `CLAUDE_CODE_GIT_BASH_PATH` didn't exist. Those versions also used any existing file at the path as the shell, without checking its name.

From v2.1.219 on, Claude Code accepts only a file named `bash.exe`, `sh.exe`, `bash`, or `sh`. For a missing path or another name, it ignores the variable, auto-detects Git Bash, and logs a warning visible with `--debug`. Dmitri fixes both cases by running `where.exe git` in PowerShell and setting the variable to that installation's `bin\bash.exe`.